Aisha normally works in Claude Code with an API key set and plan mode on. Today she wants to check whether her course-platform connector can accept lecture slides from Claude, and that setup doesn't suit a test of file transfers, the experimental MCP extension that moves files between Claude and a connector's tools.

First she picks the version. If Anthropic gave her a Claude Code version to test with, she installs it, turns off auto-updates, and starts it in her terminal. Otherwise she starts the newest version from the `latest` release channel.

Next she signs in with the Claude account that she added the connector to, with no API key set. Then she quits and starts an interactive session in a new terminal, not in plan mode or Don't Ask mode.